A user's streamed answer from the Claude Messages API stops partway, and the app wants to deliver the remainder. If the app held on to the words received so far, it can make a fresh request whose messages are both user messages: the original question comes first, followed by the saved words together with a request that Claude continue. The app streams what Claude writes next and combines it with the saved words to form a single answer. This procedure is how an app resumes an interrupted reply.